**Q: I saw something called PitchBook Premium while browsing add-ons for Claude. What is it?**

PitchBook Premium is a listing in the Claude marketplace, at claude.com/marketplace/plugins/pitchbook. It brings PitchBook's private capital market intelligence into Claude, and its tagline is "PitchBook data, embedded in the way you work." The listing carries an "Add to Claude" button and a list of the tools it provides. PitchBook calls the intelligence "industry-leading," which is the company's own description of its product. According to the listing, PitchBook clients can use it to search and analyze firms, deals, funds and key players inside their AI workflows.